Picture a Java app that requests a list of books from Claude as structured output and streams the response. When the stream is finished, the app wants a message typed to its `BookList` class. The Anthropic Java SDK covers this in the same helper that collects the stream events: the class is passed as an argument to the `message` method of `MessageAccumulator`.

```java
var books = accumulator.message(BookList.class);
```